**Worked example: how the Claude Startups "$7,000" figure is calculated**

When Anthropic expanded Claude Startups, its program for founders building on Claude, on October 6, 2026, it said members can get up to $7,000 in Claude products and credits. The total has two parts.

*Part one: Claude Team.* The program offers a free year of the Claude Team plan with up to five Premium seats. This benefit is for companies that are new to Team. Anthropic priced it at $100 per seat per month, billed annually:

5 seats × $100 × 12 months = $6,000

*Part two: the API credit.* Members receive a one-time API credit of $1,000. It becomes available as soon as the company is approved, which lets the team wire up the API, test a few ideas and run early evals straight away.

*Total:* $6,000 + $1,000 = $7,000

The words "up to" matter, because Anthropic states that the actual value depends on the number and type of seats. Consider a member company that is new to Team and takes three Premium seats instead of five. On the same price basis, its Team year comes to 3 × $100 × 12 = $3,600, and adding the $1,000 credit gives $4,600. Only the full five Premium seats, together with the credit, reach $7,000.

Two further conditions apply to anyone using these numbers. Credits are subject to Anthropic's Supplemental Credit Terms. And an update dated October 13, 2026 said that the program's current cohort was full and that new applications were not being accepted at that time.